To decide where a Claude prompt cache breakpoint goes, compare the requests that should reuse one cache and find the furthest block up to which they all match exactly. Timestamps, context specific to one request and the newly arrived message fall after that point, so none of them should carry the marker. The final block of the shared static portion is the one that receives `cache_control`.